# Code review: Windows backup paths for Claude Desktop on 3P

A pull request proposes this PowerShell list of folders to back up for Claude Desktop on third-party (3P):

```powershell
$paths = @("$env:APPDATA\Claude-3p")
```

**Comment 1: the path is outdated.** Only Claude Desktop versions earlier than 1.5186.0 stored application data under `%APPDATA%\Claude-3p\`. The first launch after an update from such a version moves the directory to `%LOCALAPPDATA%`, unless `%LOCALAPPDATA%\Claude-3p\` already exists. Use `%LOCALAPPDATA%\Claude-3p\`. The equivalents are `~/Library/Application Support/Claude-3p/` on macOS and `~/.config/Claude-3p/` on Linux, and all three are separate from standard Claude Desktop's directories.

**Comment 2: MSIX package folders are missing.** With the MSIX installer, data can also be in `Local\Claude-3p\` or, for versions earlier than 1.5186.0, `Roaming\Claude-3p\` under the package's `LocalCache`. Uninstalling or resetting the package can delete those folders' data, whereas `%LOCALAPPDATA%\Claude-3p\` and its sign-ins stay.

**Comment 3: the home folder is missing.** Live artifacts (interactive pages) and scheduled-task instructions go to `~/Claude/`, or `~/Documents/Claude/` on legacy installs, outside the application-data directory. Files that users add to a project are by default in a project folder under `~/Claude/Projects/` in Claude Desktop 20.3155.0 or later, and in 19.56994.0 or later where project chats are on.

Suggested additions:

```powershell
$cache = "$env:LOCALAPPDATA\Packages\Claude_pzs8sxrjxfjjc\LocalCache"
$paths = @(
  "$env:LOCALAPPDATA\Claude-3p",
  "$cache\Local\Claude-3p",
  "$cache\Roaming\Claude-3p",
  "$HOME\Claude",
  "$HOME\Documents\Claude"
)
```

This list addresses the three comments. It isn't a verified full inventory, because a few home-directory locations lie outside the 3P directories and are used by standard Claude Desktop too.